Two students have a weekend to build a plant-care chatbot for a hackathon. They have an AWS account and want to pick a Claude model that any Bedrock customer may use.

Amazon Bedrock decides access separately for each Claude model. On `bedrock-mantle`, the endpoint that serves Claude through the Messages API, six models are open to all Amazon Bedrock customers:

| Model | ID for the `model` field |
| --- | --- |
| Claude Fable 5.1 | `anthropic.claude-fable-5-1` |
| Claude Fable 5 | `anthropic.claude-fable-5` |
| Claude Opus 4.8 | `anthropic.claude-opus-4-8` |
| Claude Opus 4.7 | `anthropic.claude-opus-4-7` |
| Claude Sonnet 5 | `anthropic.claude-sonnet-5` |
| Claude Haiku 4.5 | `anthropic.claude-haiku-4-5` |

The students still need Amazon Bedrock model access enabled in their AWS account for whichever model they choose. For models outside this list, the criteria appear under Amazon Bedrock model access in the AWS console.